# Code review: upgrading the Anthropic Python SDK from 2.15.0 to 2.18.0

The pull request raises the SDK pin and leaves these lines untouched:

```python
ref = profile.external_id
joined = profile.external_user_onboarded_at
grants = profile.trust_grants

assert "[TypeVar]" in repr(message)   # message comes from parse()

schema = transform_schema(Invoice)    # Invoice's schema changes at runtime
```

**Lines 1 to 3.** Here `profile` is a beta user profile. Version 2.18.0 (2026-12-07) removed all three fields, together with the type behind `trust_grants`. Please switch to the replacements:

```python
ref = profile.external_user_details.reference_id
joined = profile.external_user_details.onboarded_at
programs = profile.programs
```

**The assertion.** It will fail after the upgrade. Version 2.17.0 (2026-12-03) changed `parse()`, the tool runner and message threads to return plain `ParsedMessage` or `ParsedBetaMessage`, as `stream()` does, in place of a generated `ParsedMessage[TypeVar]` subclass. `ParsedTextBlock` and `ParsedBetaTextBlock` changed the same way. Delete the check. These messages also became picklable, so `pickle.dumps(message)` is available if we cache results.

**The schema line.** This one raises a quieter problem. Version 2.16.0 (2026-12-01) made `transform_schema()` generate a model class's JSON schema a single time, so `Invoice` keeps the schema it had when first passed. `parse()` and `stream()` already worked that way. Since our schema changes, pass the generated schema so it is rebuilt on each call:

```python
schema = transform_schema(Invoice.model_json_schema())
```